Several engineers at a weather agency sit behind a web proxy, and one of them cannot log in from her terminal. The attempt ends with `Login Error: Hostname/IP does not match certificate's altnames`, and the desktop team starts inspecting certificates.

For a Claude for Government gateway sign-in in Claude Code, the likely cause is a combination of two things: the proxy's address starts with `https://`, and Claude Code is older than 2.1.307. The fix is to update Claude Code and have the user sign in again.

She can see the installed version with `claude --version` in a terminal. The Claude for Government setup, which is in early access, requires Claude Code 2.1.336 or later. Its managed settings turn off background updates, so the new version comes through the agency's software deployment tooling, `claude update` (standard installer), or the package manager.